**Do I have to export HubSpot data before Claude can use it?**

*I've always assumed I need to download a spreadsheet from HubSpot and upload it to Claude. And if I hook it up directly, can Claude see everything in our company's account?*

The export step isn't needed once you add a connector. A connector gives Claude access to a tool your team already uses, such as HubSpot, so Claude can look up your channel numbers itself with nothing exported or uploaded first. As for access, Claude works through your own account in each connected tool, so it has the same access you do. What Claude can reach in HubSpot matches what your account can reach.